Create the working directory first, because a Python worker serving Model Context Protocol (MCP) tools as Claude Managed Agents (beta) custom tools needs its `workdir` in place at startup. Next, take the environment ID and key from `ANTHROPIC_ENVIRONMENT_ID` and `ANTHROPIC_ENVIRONMENT_KEY`, convert each listed MCP tool, and return those tools with the built-in toolset from the `tools` factory:

```python
listed = await mcp_session.list_tools()
mcp_tools = [async_mcp_tool(tool, mcp_session) for tool in listed.tools]
await EnvironmentWorker(
    client,
    environment_id=environment_id,
    environment_key=environment_key,
    workdir="/workspace",
    tools=lambda env: [*beta_agent_toolset_20260401(env), *mcp_tools],
).run()
```

The self-hosted sandbox worker is launched by `EnvironmentWorker(...).run()`.